`DocumentBlockParam::from_file_id` in the Anthropic Rust SDK builds a message block that refers to a document, such as a PDF, already uploaded through the Files API. It takes the uploaded file's ID, written `&file.id`, where `file` is the object that the upload returned. Both `DocumentBlockParam` and `ContentBlockParam` are imported from `anthropic::types::messages`.

```rust
use anthropic::types::messages::{ContentBlockParam, DocumentBlockParam};

let doc = DocumentBlockParam::from_file_id(&file.id);
```